**Can my Access Transparency log verifier be stateless? And how often should it run?**

It needs state. With the transparency log, a beta part of the Claude Compliance API, keep the most recent checkpoint you verified in durable storage. A checkpoint is Anthropic's signed statement of the log's origin, size and root hash.

Without an earlier checkpoint, a run can only tell you that the log is consistent today. With one, a consistency proof shows that the current log extends the history you saw before, so you can say it has stayed consistent since you began watching.

For scheduling, verify once a day at minimum. Running the job every hour is also reasonable.